**The `doctor` check on our self-hosted Agent Proxy complains about our address. I assumed there was just one allowlist to edit. Is there?**

There are two lists, and the `API:` line of `claude self-hosted-agent-proxy doctor` tells you which one applies. If it reports an address that the environment doesn't allow, the environment's address list, `allowed_source_cidrs`, is the cause. Ask the organization admin who set that list to add the proxy's outbound address. If the line reports an IP address outside the organization's `allowed range`, the cause is your organization's IP allowlist, and the proxy's outbound address needs to be added there. Either way, the address to add is the proxy's outbound address.